**What counts as a failed run for a Claude Code policy helper? Just a non-zero exit?**

More than that. A `policyHelper` run fails in any of these cases:

* `path` breaks the rules for `policyHelper.path`, such as being absolute and normalized.
* No regular file exists at `path`. This check happens before launch and shares the `timeoutMs` budget, so an unresponsive network mount can fail the run.
* The helper exits non-zero, is still running when `timeoutMs` elapses, or never starts, for example because it isn't executable.
* It writes more than 1 MiB to stdout or to stderr.
* Stdout isn't a single JSON object.
* `managedSettings` contains a schema violation that Claude Code can't repair.

At startup, any one of these makes Claude Code refuse to start.